A controller dreads closing the books each month, and the AI tools she has tried only tell her which spreadsheet formula to type. League's finance team was in a similar position. Signy Roland, AVP of AI Transformation at the healthcare software company, said in Anthropic's customer Q&A with League that the team now has more than 60 automated processes for month-end, quarter-end and payroll, work that all used to be handled manually. The earlier tools League tried could set up the plan or say which formula to use in a spreadsheet. "Doing the work itself was the part only Claude unlocked," Roland said. She called finance the clearest example of teams that aren't coders or engineers going "from AI telling them how to do something to AI just doing it."